**Q: Do I have to buffer the entire response before showing anything if server-side fallback is on? I figured streaming and fallback couldn't mix.**

They can mix. On the Claude API, server-side fallback means that another model takes over on the server when a request is refused, and it can be combined with a streamed response. Your application can do three things in that setup: display text as it streams in, mark the point at which another model takes over, and find out which model answered. Claude Platform has a worked example of all three, "Streaming a response with server-side fallback," which is a good starting point for an interface that renders output progressively.